Two colleagues disagree about tuning a Claude-powered campground booking assistant. One wants each eval round to carry a pile of fixes: a new tone, a rewritten tool description, extra rules about pets. The other prefers tiny, cautious tweaks, such as moving a comma.

In eval hill-climbing (`/claude-api hillclimb`), both habits waste the round. With several unrelated edits stacked together, a higher score cannot be credited to any one of them, and a lower score gives no clue about which to revert. The tiny tweak fails differently. If its best-case gain sits inside the noise floor, the variation a score shows by chance, then keeping or reverting it is mostly luck, and a string of such tweaks spends full eval passes learning nothing. A useful round tests one hypothesis with a change large enough to see.